**Q: I'm a little nervous about letting my agent edit files. If it makes a mess, does the Claude Agent SDK give me some way to go back?**

The feature you want is file checkpointing, which makes the agent's file edits rewindable. You turn it on with the option `enableFileCheckpointing` in TypeScript or `enable_file_checkpointing` in Python. It is a field of the options object that you pass when the session starts, `Options` in TypeScript and `ClaudeAgentOptions` in Python.

Checkpointing is about rewinding file edits. Deciding what the agent may do in the first place is handled elsewhere: `permissionMode` / `permission_mode` controls what it can do without approval, and `canUseTool` / `can_use_tool` takes your own approval callback for tool calls.